**MCP calls go to an outside server, so approval pauses in Managed Agents only affect the built-in tools, correct?**

No. In Claude Managed Agents (beta header `managed-agents-2026-04-01`), any of the three tool-use event types can be held for approval: `agent.tool_use`, `agent.mcp_tool_use` and `agent.custom_tool_use`. A handler that inspects only `agent.tool_use` misses paused MCP calls and paused custom tool calls.

The marker is identical on all three: the event carries `"evaluated_permission": "ask"`. That value appears under the `always_ask` permission policy, or under `auto` when it makes no determination. A call marked this way waits until your client answers it with a `user.tool_confirmation` event whose `tool_use_id` is the paused event's `id` and whose `result` is `allow` or `deny`.